`anthropic-efs-transcripts-expiry` and `anthropic-efs-review-summaries-expiry` are lifecycle rules in the Enterprise Frontier Safeguards (EFS) Terraform setup file for a customer-held Amazon S3 bucket. They expire objects under `transcripts/` and `review-summaries/` after `transcripts_expiry_days`, and noncurrent versions after 3 days. A third rule matches every key that begins with `review-` and uses one variable for both kinds of version:

```hcl
rule {
  id     = "anthropic-efs-review-expiry"
  status = "Enabled"
  filter {
    prefix = "review-"
  }
  expiration {
    days = var.review_expiry_days
  }
  noncurrent_version_expiration {
    noncurrent_days = var.review_expiry_days
  }
}
```